**Tight budget on Claude Opus 5: thinking off, or thinking on with `low` effort?**

Choose thinking on with `low` effort. For most tasks it outperforms disabled thinking at a similar cost. It is also the primary mitigation for two artifacts that Claude Opus 5 can occasionally produce when thinking is disabled: a tool call written out as ordinary text, and internal XML tags appearing in the visible response. Treat effort, the parameter that governs how much the model thinks, as your dial for token cost. Thinking is on by default for Claude Opus 5, so you only need to stop disabling it and lower the effort level.